**Which HTTP headers will the egress gateway fill with a secret when a sandbox makes a request? Still learning self-hosted Claude Managed Agents.**

Only the headers named in `egress.swap_header_names` can receive a credential's value. Out of the box, that list is just `Authorization`. The matching environment variable is `CMA_EGRESS__SWAP_HEADER_NAMES`.

If a service reads its credential from another header, say `X-Service-Token`, you supply your own list. That list replaces the default instead of extending it. A list with only `X-Service-Token` means that the gateway can no longer put a value in `Authorization`, so name both headers. Like the other egress gateway settings, this one may be set only with `egress.gateway_enabled: true`. Without that, the server doesn't start.